# Design note: a recurring tenant-wide cost report

**Goal.** Produce a monthly cost table with one line per organization in a Claude for Government tenant, using the Analytics API with a tenant usage key (beta).

**Coverage.** While the tenant's **Tenant usage keys** setting is on, the key reads every organization that isn't excluded by its settings, active or deactivated. Past months can be backfilled, since usage from before the setting was turned on is readable.

**Grouping.** The job sends `group_by[]=organization_id`, one of three parameters that only tenant usage keys accept, to split the rows by organization.

**Handling exclusions.** A request that covers an excluded organization fails with a 400 error, so the job needs one of three approaches:

* `organization_ids[]` reads only the named organizations, up to 100, using `id` values from the response's `organizations`. An organization created after the list was written would drop out of the report without any error.
* `allow_excluded_organizations=true` reads the other organizations when an excluded one is covered, and there is no list to maintain.
* Choosing **Must use this value** for **Tenant usage keys** on the tenant Config page and saving locks the setting on, after which every organization is read.

The job uses `allow_excluded_organizations=true`. If the report must contain every organization, a tenant administrator applies the lock.

**Completeness check.** The response's `data_refreshed_at` is a midnight UTC, or `null` if no day in the range is readable yet. The job publishes only when that value is at or after the `ending_at` it sent, the point at which all days are included.

**Record keeping.** A day's figures can rise even after that check passes, so the job stores a copy of each published table.